Saying that a vendor caused a defect has commercial weight, and it sets off a search for an alternate source of supply. Claude for Manufacturing therefore requires a person to own that determination before sourcing work proceeds. The mechanism is an `approval_state` field on the flag itself, checked by the `supplier-quote-request` skill, which will not go ahead on anything unapproved. The flag in question is the supplier-caused flag emitted by the plugin's `root-cause-capa` skill, from Anthropic's anthropics/claude-plugins-official repository.